Tomás maintains a small in-house HTTP wrapper for a logistics company, and he has to decide which headers it attaches when it registers a Claude agent on `api.anthropic.com`.

The call he is wrapping is Create Agent (`POST /v1/agents`), part of the Claude API's Managed Agents beta. Anthropic's curl example for it sends four headers:

```bash
-H 'Content-Type: application/json'
-H 'anthropic-version: 2026-10-21'
-H 'anthropic-beta: managed-agents-2026-04-01'
-H "Authorization: Bearer $ANTHROPIC_API_KEY"
```

The first declares the JSON body, and the second names the API version. The third opts in to the beta, which this endpoint requires on every request. The fourth passes his API key as a bearer token read from an environment variable. That last header is written in double quotes so the shell expands `$ANTHROPIC_API_KEY`, while the three fixed headers use single quotes.